"What if the API won't hold the conversation for us?" asks a reviewer looking at a podcast producer's show-notes agent. The Python developer starts writing an exception handler around the tool loop that would rebuild the runner and begin again.

The Claude SDK's beta tool runner already covers this case. In releases that ship the thread helper (Python `anthropic` 2.2.0 or later), and on platforms that support threads, the runner uses a message thread by default. A message thread is a beta Messages API feature in which the server briefly keeps the conversation, driven by the `thread` request field.

The runner's thread uses the `continue_unthreaded` behavior. When the API answers with a `thread_unsupported_request` error, the runner re-sends that same turn without `thread`, and it leaves `thread` off every later turn too. The show-notes run carries on as an ordinary unthreaded loop, so the handler for that error is unnecessary.